The Message Batches API, Claude's endpoint for processing Messages API requests asynchronously, supports most Messages API features. Vision, tools and caching are among them. Support is broad but not complete: a batched request can't set `stream`, `speed`, `fallbacks` or `max_tokens: 0`, and it can't use async tools (the wait tool, or `status` on a `tool_result`).